# Briefing: List Effective Spend Limits in the Claude API

The Claude API includes an operation named **List Effective Spend Limits**. It belongs to the organization part of the API reference on platform.claude.com, under spend limits, on a page titled "Effective":

`https://platform.claude.com/docs/en/api/organization/spend_limits/effective`

## The request

The operation uses the HTTP method GET with this path:

```
GET /v1/organizations/spend_limits/effective
```

## What it lists

Anthropic's reference describes the endpoint in one sentence: "List each member's effective spend limit and period-to-date spend." The listing therefore goes member by member through the organization, and it covers two things for every member:

| Item | What it is |
|---|---|
| Effective spend limit | The spend limit in effect for that member |
| Period-to-date spend | The amount that member has spent so far in the period |

Both items come from the same endpoint. Someone who wants to see a member's spend next to that member's limit calls `GET /v1/organizations/spend_limits/effective` and reads the two together, because List Effective Spend Limits reports the limit and the spending for each member of the organization.